Switching to **Customer use** in the Verification Portal, the answer for organizations whose product or service is used by people outside the business, ends access that's only for internal use and can block some requests. You can't move back to **Internal use** on your own. Likewise, you can't remove a record that an organization doesn't process protected health information (PHI). Contact Anthropic support for either. Both answers come up when getting Enterprise Frontier Safeguards (beta) on Claude Platform.